**Q: I'm new to this and about to try a full run of the clinical-trial-protocol skill. How will I know how far along it is, and what happens if something breaks in the middle?**

The clinical-trial-protocol skill, part of Anthropic's anthropics/healthcare repository, tells Claude to report progress throughout the six-step full workflow. Claude is to display "Progress: [X/6] steps complete" together with an estimated remaining time. Any step already marked complete in the saved metadata is skipped, with the message "✓ Step [X] already complete". If a step fails, the skill's instruction is for Claude to ask you whether to retry or exit, and to save the current state so that the workflow can resume.